Claude Code is the product used by a large European life sciences company that cut clinical study documentation from 10 weeks to 10 minutes, a figure Anthropic's enterprise page labelled 1000x. The company said: "In a highly regulated industry, we can't just throw our data and information into a large language model and hope for the best. Our conversations with Anthropic really guided in the ways we can securely use Claude for planning, for strategic tasks, for code generation."